A product manager is preparing to ship a networked device with an admin console. The draft spec has a factory-set password and an optional second login factor, and she wants to know the least her team should commit to on security.

Anthropic's article "Preparing your security program for AI-accelerated offense" recommends adopting Secure by Design practices as part of its advice on finding bugs before shipping. It calls CISA's pledge commitments a reasonable minimum bar and lists three of them: multi-factor authentication by default, no default passwords, and transparent vulnerability reporting.

Measured against that bar, her spec needs changes. The factory-set password has to go, and multi-factor authentication has to be on by default rather than optional. The team also needs to report vulnerabilities transparently.